**Worked example: migrating a reporting job to Claude API version `2026-10-21`**

A nightly Python job builds a report from two places: the Admin API, for rate limits and API keys, and the Claude Enterprise Analytics API, for usage, cost and activity. Its original parsing code was:

```python
kind = limit_entry["group_type"]
ws = api_key["workspace_id"]
who = usage_row["actor"]["email"]
items = activity_response["summaries"]
```

None of those four fields is returned under `2026-10-21`, so each line needs a replacement.

Rate-limit entries come first. For both organizations and workspaces, `group_type` gives way to `group.type`, a `type` field within a `group` object. The response to setting a workspace's rate limits follows the same change.

API keys report their workspace in `scope.workspace_id`. The field contains the workspace ID even when the key is in the default workspace, and it is absent for a key scoped to the organization.

In the Claude Enterprise Analytics API, the per-user usage report and the per-user cost report both drop `actor.email` in favor of `actor.email_address`. The activity summaries response carries `data` where it used to carry `summaries`.

The migrated code reads:

```python
kind = limit_entry["group"]["type"]
ws = api_key["scope"].get("workspace_id")  # None for an organization-scoped key
who = usage_row["actor"]["email_address"]
items = activity_response["data"]
```

Two of the four edits are plain renames, and the other two move a value into a nested object. The job's code for cost rows needs the same `email_address` edit that the usage rows received.